**Questions and answers about Canary Data for Claude**

**Which tool does the Canary Data plugin list?**
The Canary Data page on the Claude marketplace names a single tool, `new_accounting_issue`. The name is the only detail that the page supplies about it.

**Which companies can be analyzed with it?**
The listing's stated scope is "any publicly traded business". It says that a user can carry out in-depth analysis of such a company while working within Claude.

**Is Canary Data only for studying a company that the user has already chosen?**
No. Besides in-depth analysis, the listing says that the plugin can be used to generate new investment ideas.

**Where does the underlying material come from?**
The marketplace listing credits Canary itself, describing "proprietary Canary datasets, intelligence and synthesis" as the basis for both the idea generation and the company analysis.

**Can it be paired with other finance integrations?**
The listing says so. It claims that Canary works well with other financial MCPs, which are integrations built on the Model Context Protocol that link Claude to external tools and data. The listing presents the result of combining Canary with them as turning Claude into "a world-class investment analyst", and it does not name particular MCPs.

**How does the plugin summarize itself?**
Its tagline on the Claude marketplace is "Perform world-class investment analysis". The phrase "world-class", used in both the tagline and the description, is the Canary Data listing's own characterization.